**One Assistant, Two Settings: Resolve in a Distillery and in Disaster Response**

IFS Nexus Black's Resolve, an AI assistant built on Claude, appears in two settings in Anthropic's customer story on the company: a William Grant & Sons distillery and utility work around storms.

| | Distillery | Disaster response |
|---|---|---|
| Looking ahead | Predicts failures before they happen | Assesses when storms could intensify and which areas face the highest risk of disruption |
| Inputs described | Complex plant schematics and existing sensors | Image or video capture on-site |
| Help during a repair | Diagnoses faults in real time | Advises the engineer and automatically redirects essential parts |

In both places Resolve works first on anticipation and then on the repair itself. The disaster case adds a layer of logistics: once high-risk areas are identified, utility technicians are directed to the highest-priority sites, and teams from different utilities are coordinated. At the distillery, the real-time diagnosis is credited to a combination of IFS's domain expertise and Claude's multimodal capabilities, the ability to handle inputs such as images alongside text.

Those capabilities are central to Resolve in general. The product uses them to analyze thousands of equipment images, to correlate sensor readings, and to connect patterns between visual inspections and operational data, so that a problem is found before it turns into a failure.

Two headline results for IFS Nexus Black's use of Claude appear in the story. Faults in assets at a plant, site or in the field are resolved 25% faster, and manufacturers are helped to shift from reactive repairs to predictive maintenance.